Writers at a greeting-card company want to browse the verses that their Claude-based tool produced last week, next to the requests that led to them. A developer pointed a small viewer at the company's bucket, and some of the files show nothing legible.

In Enterprise Frontier Safeguards (EFS, in beta) customer-owned storage, two data categories contain prompts and responses. Sealed Safety Data holds them encrypted in Anthropic's format, and the customer's team can't read it, even in storage that it owns. A Transcript is a readable copy of a prompt and response, provided for the team to read.

The viewer should read Transcripts. On Claude Platform, keeping Transcripts in the customer's bucket is optional, so the developer has to confirm that the bucket was selected for them. Claude Platform on AWS and Claude Models on Google Cloud (Anthropic managed) require the bucket for Transcripts.